An engineering manager at a company on a claude.ai Enterprise plan keeps getting the same request: developers want chat messages and alerts delivered straight into their open Claude Code sessions, and a startup warning tells them to ask an admin.

The feature is Claude Code channels, MCP servers that push events into a running session, currently in research preview. On Team and Enterprise plans they stay blocked until the organization enables them, and there are two ways to do it. One is the claude.ai page at Organization settings > Claude Code > Channels, which requires the Owner role. The other is to set the key in managed settings:

```json
{
  "channelsEnabled": true
}
```

After either step, users in the organization can opt channel servers into individual sessions with `--channels`. If the manager isn't an Owner, the claude.ai route needs someone who is.